Missing the 15-minute window during Workload Identity Federation setup does not undo any work. The issuer, the service account and the federation rule all remain in place, and another test can be started from the rule's detail page in the Claude Console. The window exists so that the workload can perform a successful token exchange and show that the configuration functions. It opens once the resources are created, during the connection test of the Connect workload wizard.